`/hookify`, the hookify plugin's command for creating rules that prevent unwanted behaviors, gives Claude a four-step procedure. Step 1 is to gather behavior information. Step 2 is to present the findings to the user. Step 3 is to generate rule files, and Step 4 is to create the files and confirm. The command belongs to Anthropic's anthropics/claude-plugins-official repository.